**I size `max_tokens` to fit my JSON closely. Is that still fine for structured outputs on Claude Sonnet 5.6?**

A tight fit is risky on this model. With structured outputs or strict tool use, a Claude Sonnet 5.6 response can consume more output tokens than you see returned. Estimate the output you expect, thinking included, and set `max_tokens` to about double that amount.

Thinking belongs in the estimate because it is always on for Claude Sonnet 5.6 and counts toward the limit. A response can even stop with `stop_reason: "max_tokens"` before producing any text. The parameter is spelled `maxTokens` in the Java and PHP SDKs and `MaxTokens` in the C# and Go SDKs.